**Q: Registering our own Entra app for Claude for Outlook. Account type? Redirect URI?**

In the Microsoft Entra admin center, open App registrations and create a new registration. For the account type, choose "Accounts in this organizational directory only", which makes it a single-tenant application.

Next, go to Authentication and add a Single-page application platform with this redirect URI:

```
brk-multihub://pivot.claude.ai
```

Under Advanced settings, switch "Allow public client flows" to Yes.

Those steps cover registration and authentication. The Claude for Outlook add-in can use the app once you have also added its Microsoft Graph permissions, granted admin consent, and put the client ID in the add-in manifest.